An agent that obtains a fresh MCP authorization token partway through a Claude API message thread (beta) can send the new token on its next request and stay on the same thread. Tokens may change between requests, although the rest of the server configuration must stay as it was at creation. The API keeps no copy of the token, the server URL or the container `id`. Each request that relies on an MCP server or a container therefore has to carry `mcp_servers` or `container` again.